**How do I get the TypeScript tool runner to summarize the conversation automatically once it reaches about 100k tokens?**

Use server-side compaction, a beta feature in which the Claude API does the summarizing itself. With the TypeScript SDK for API version `2026-10-21`, add two parameters to `client.beta.messages.toolRunner`: the beta name and a context management edit with a token trigger.

```typescript
const runner = client.beta.messages.toolRunner({
  // ...your usual runner parameters
  betas: ["compact-2026-01-12"],
  context_management: {
    edits: [{ type: "compact_20260112", trigger: { type: "input_tokens", value: 100_000 } }]
  }
});
```

Mind the two spellings: the beta is `compact-2026-01-12` with hyphens, while the edit type is `compact_20260112`. The trigger's `value` holds the input-token threshold, here 100,000, and it can't be lower than 50,000.